**Q: If someone approves a script once, should I remember that per domain?** *Experienced with Playwright, new to Claude's browser toolset.*

Remember it more narrowly. In the browser toolset class (beta, Python and TypeScript SDKs), Anthropic's example `confirm` callable approves ungated members, asks a person about gated ones, and keys each approval on member, page URL and exact input. A tab with no URL, or with a scheme other than `http` or `https`, has no web origin and prompts every time. Here `ask_user` is your prompt function.

```python
import json
from urllib.parse import urlsplit

GATED = {"javascript_exec", "file_upload"}

def shown(value):
    return json.dumps(value, ensure_ascii=True, indent=2)

def make_confirm():
    granted = set()

    def confirm(context):
        name = context.member
        if name not in GATED:
            return True
        detail = shown(context.input.to_dict())
        page = context.tab_url
        where = shown(page) if page else "a tab with no URL"
        question = f"Allow {name} on {where}?\n{detail}"
        if page is None or urlsplit(page).scheme not in ("http", "https"):
            return ask_user(question)
        key = (name, page, detail)
        if key not in granted and ask_user(question):
            granted.add(key)
        return key in granted

    return confirm
```